A paralegal sending marked-up edits to the other side worries that one wording change slipped in without showing as a revision. Anthropic's docx skill notes that this is easy to do by accident and invisible in the view where all changes are accepted. Its validation script runs XSD (XML schema) checks on the edited file:

```bash
python scripts/office/validate.py out.docx --original doc.docx
```

Adding `--auto-repair` fixes common issues. For redlining, meaning editing with tracked changes, the skill says to add `--author "<the name you redlined under>"`, an option that needs `--original`. The script then reports any text that was changed without a `<w:ins>` or `<w:del>` element around it, those being the tags that mark tracked insertions and deletions.